`skill_name` is the string that names the skill in each row returned by Get Skill Usage (`GET /v1/organizations/analytics/skills`), the beta analytics endpoint for organizations on a Claude Enterprise plan. Every row has it, but the value is not always readable. For user and organization skill types, and for skills delivered by plugins, it can be an opaque skill id, because usage reports generally withhold the names that people gave those skills. A second field, `skill_display_name`, holds a human-readable name when one can be resolved and is null otherwise.